**My request hook on the self-hosted Agent Proxy only scans the body when there's a `Content-Length` header, and some uploads slip past it. Why?**

A chunked body comes without `Content-Length`, so your condition skips those requests. If a rule in the hook, the executable named `request`, checks bodies, it must read the body whether or not that header is present. The self-hosted Agent Proxy hands the hook a chunked body as one chunk, after the empty line that ends the headers.

There's a second way to miss data. After the request line, read the headers and body you check with one command, because a later read of standard input can miss them.